Half the cost comes off a large job on the Claude API when its Messages requests are processed asynchronously as a batch. A company summarizing an archive of old support tickets, for instance, has a high volume of requests that suits this approach. The 50 percent cost reduction applies to requests submitted at this endpoint of the Message Batches API:

```
POST /v1/messages/batches
```